**Q: I'm new to the privacy-legal plugin from anthropics/claude-for-legal. How do I start a triage, and what kind of request is it meant for?**

Type the `/privacy-legal:use-case-triage` command and follow it with a description of the data processing activity or feature:

```
/privacy-legal:use-case-triage "New feature that uses behavioral data to personalize content recommendations"
```

The use-case-triage skill is designed for requests like "does this need a PIA" (a PIA is a privacy impact assessment), "triage this feature", "privacy check on X" or "is this okay from a privacy perspective". It also applies when someone describes a new data processing activity, a product feature or a vendor relationship without using any of those phrases.